A "generated interface", in the `launch-your-agent` Claude Code skill, can mean graphical output, a results viewer over the Files/Sessions API, or a way to interact with the agent, whichever suits the need. CLAUDE.md in the anthropics/launch-your-agent repository treats it as a standard tailored-extension offer, meaning an upgrade suggested for the founder's use case. It is never a default part of v0, the first scoped version of the agent built on Claude Managed Agents.